**Q: How should I word a prompt so Claude counts objects in an image accurately?**

Give Claude a method with a built-in check instead of a bare question like "How many marbles are in this image?" First have it identify each unique object individually and number it. Then have it verify the result by counting a different way. For a photo of marbles, the prompt reads:

```
Analyze this image of marbles and determine the exact count using this methodology:
1. Begin by identifying each unique marble one at a time. Assign each a number as you identify it.
2. Verify your result by counting with a different method. Start from the bottom-left corner and work row by row, from left to right.
What is the exact, verified number of marbles in this image?
```

Send this text in the same message as the image, and replace "marbles" with whatever you need counted.